**When the itinovo CRM plugin follows up quotes, does it only look at the ones I sent that got no reply?**

It looks wider than that. The `follow-up-open-quotes` skill of the itinovo CRM plugin, listed in the Claude marketplace, finds the quotes in itinovo that are still waiting for an answer, and the listing names five kinds: sent and not answered, opened, with a change request, expired, or drafts left unsent. A draft that never went out is therefore picked up, and so is an expired quote. For each quote it finds, the skill proposes the next step, such as a follow-up task.